Sending a question and reading the answer took `agent.query(...)` and `agent.receive_response()` in the Python Claude Agent SDK. Claude Managed Agents (beta) does it with events, in a set order: open the stream, send a `user.message` within the stream's context, then loop. Reply text is assembled from the `text` blocks in `event.content` of `agent.message`, and an `agent.custom_tool_use` event gets a result in reply. An idle event ends the loop only after this check:

```python
if event.type == "session.status_idle":
    if event.stop_reason and event.stop_reason.type == "end_turn":
        break
```

The call that opens the stream is `client.beta.sessions.events.stream(session.id)`.